`mcp_toolset` is the entry in an agent's `tools` list that points at a declared MCP server by name. In Claude Managed Agents (beta), pairing it with an `mcp_servers` entry called `github` gives the agent GitHub MCP access. The definition stores the server URL `https://api.githubcopilot.com/mcp/` and contains no authentication token. In Python:

```python
agent = client.beta.agents.create(
    name="Code Reviewer",
    model="claude-opus-5-6",
    system="You are a code review assistant with access to GitHub.",
    mcp_servers=[
        {
            "type": "url",
            "name": "github",
            "url": "https://api.githubcopilot.com/mcp/",
        },
    ],
    tools=[
        {"type": "mcp_toolset", "mcp_server_name": "github"},
    ],
)
```